**I run Claude Code against our internal gateway and get 400s mentioning `context_management` and `Extra inputs are not permitted`. Can I make the client stop sending those fields?**

Mostly, yes. Errors like these, or others naming unrecognized fields, mean the gateway forwards your requests to an upstream that rejects fields Claude Code sends to Anthropic-format endpoints. This variable suppresses most pre-release fields:

```bash
export CLAUDE_CODE_DISABLE_EXPERIMENTAL_BETAS=1
```

It doesn't cover everything, because some betas aren't gated by the flag. For those, set the `CLAUDE_CODE_USE_*` provider variable that matches your upstream, such as `CLAUDE_CODE_USE_BEDROCK` for Amazon Bedrock. Claude Code then sends only what that provider accepts.